Ana is documenting a game studio's build tools for Claude Code. She has a pile of loose notes about lint runs, folder layout, the main entry script and the team's naming habits, and she is unsure where each note belongs.

The claude-md-improver skill in Anthropic's CLAUDE.md Management plugin recommends sections for CLAUDE.md, the file that gives Claude Code project context, and says what each one covers. Four of them match her pile:

- **Commands** covers build, test, dev and lint.
- **Architecture** covers directory structure.
- **Key Files** covers entry points and config.
- **Code Style** covers project conventions.

Her lint note goes under Commands, the folder layout under Architecture, the entry script under Key Files, and the naming habits under Code Style. These four are part of a list of eight, completed by Environment, Testing, Gotchas and Workflow, and the skill says to use only what is relevant.